The Public Holdings connector for Claude, which brings in a user's Public investment portfolio, lists tools for events among its 24 tools. They include `get_current_event`, `get_event_categories`, `get_event_contract_bars`, `get_event_details` and `get_event_summary`. Four of these five names start with `get_event_`, and `get_current_event` is the one that does not.